An operations chief must explain to her board what AI is returning for staff who don't write code: marketers, support agents, account managers. She has no obvious number to show.

In his Office Hours interview with Boris Cherny, DoorDash co-founder and CTO Andy Fang described two ways DoorDash was thinking about return on investment in knowledge work at the time. The first is raising the baseline: how much time AI saves the average person on tasks that everybody needs to do. The second works per department or domain: identifying particular workflows to automate that would make that department significantly more efficient to run. Fang thought the second might end up being more impactful. He was candid about the limits, saying DoorDash was so early in knowledge work that it was "in an exploration phase right now." The chief could borrow both lenses while reporting that same uncertainty.